Ticket scans at a concert venue arrive all evening, and the venue's developer wants each scan to land in a BigQuery table as it happens. The streaming insert in the BigQuery REST API does this, as described in the bigquery-api skill of the bigquery plugin (anthropics/claude-tag-plugins):

```
POST /projects/{p}/datasets/{d}/tables/{t}/insertAll

{"rows":[{"insertId":"dedupe-key","json":{"col":"val"}}]}
```

Each entry in `rows` carries the column values under `json` and an `insertId`, a per-row key used for best-effort deduplication. The call is not transactional, so the developer cannot treat a batch as all or nothing. Problems are reported row by row in `insertErrors`, and his code has to read that field in the response to learn which scans were rejected.